A supply-chain forecasting vendor serves Claude through Amazon Bedrock. The launch plan says to accept Anthropic's agreement on Monday morning and move the qualifying clients' requests over that afternoon, treating zero data retention (ZDR) as live.

The plan skips steps that apply on any cloud platform. Before accepting the Platform Zero Data Retention terms, the vendor contacts its Anthropic account team, because the team might need to set up access first. Until the account team confirms that ZDR is on for that platform, the vendor shouldn't rely on it or move eligible traffic there.

Amazon Bedrock can add one more step: the vendor might also have to opt in at AWS after accepting. The developer rewrites the plan to contact the account team, accept the terms, opt in at AWS if required, and wait for confirmation before moving eligible clients.